**Computer Use and the Order of Tools in Claude Cowork**

Computer use is the capability that lets Claude operate a person's computer directly, clicking, typing, and opening apps as a person would. It is in beta for Pro, Max, and Ultra plans and is offered in Claude Cowork and Claude Code inside the Claude Desktop application, on both macOS and Windows. Enabling it is the only setup. Once it is on, Claude can work in the browser, open files, and run dev tools. It carries risks, because no sandbox separates Claude from the applications it operates.

Turning the feature on does not make the screen Claude's first choice. Claude may go to the screen when it lacks a connector or tool for the job. In Cowork, Claude reaches for the most precise tool first:

1. **Connectors.** These are direct integrations with services such as Gmail, Google Drive, Microsoft 365, or Slack. When one is available, Claude uses it.
2. **Browser.** Without a connector, Claude may work in the browser built into the Claude Desktop app, or in the person's own Chrome through Claude in Chrome if that is the preferred browser.
3. **Screen interaction.** Last comes computer use, in which Claude clicks, types, and navigates desktop apps.

Speed and reliability explain the ranking. Connectors are the fastest and most reliable path, and Claude typically prioritizes the fastest method. Slack shows the gap: retrieving messages through a Slack connection takes seconds, whereas finding the same messages by navigating Slack on screen takes much longer and is more error-prone.